The IT lead at a veterinary clinic chain runs a Claude Enterprise MCP tunnel with Docker Compose for its appointment system. She supplied no certificate at deployment, so the setup component created the tunnel's certificate authority (CA). She has just deleted that CA and rerun setup, and she can't tell by looking whether the two files in `data/` belong together.

OpenSSL 3 answers that. From the deployment directory, check that the stored CA, `data/ca.crt`, signed the stored server certificate, `data/tls.crt`:

```bash
sudo openssl verify -no-CApath -no-CAstore -CAfile data/ca.crt data/tls.crt
```

She continues the replacement only if the command prints `OK`. Any other output means that she revokes nothing. The caution matters because requests fail immediately on an install that still uses a revoked CA.